Three suppliers, three ways of giving notice: a paralegal at an importer must cancel one contract by email, one by certified mail at home and one by registered post abroad. She asks how much delivery time to allow for each.

The renewal-tracker skill in the commercial-legal plugin, from Anthropic's claude-for-legal GitHub repository, stores that allowance in the register field `transit_buffer_days`. The values are 0 for electronic notice, 5 for domestic certified mail and 10 for international registered post. If the contract specifies its own period, the contract's figure is used.

The buffer is subtracted from `cancel_by_effective`, the last business day on which notice is effective, to give the send-by date. In the upcoming-renewals report, a detail column shows `cancel_by_effective`, `notice_method` and `transit_buffer_days`, so she can see the gap and challenge a buffer that looks wrong.